**Fields in a service account workspace membership**

*Q: Which fields should I expect on each item when I list a service account's workspaces with the Claude API?*

The example 200 response for List Workspaces For Service Account (`GET /v1/organizations/service_accounts/{service_account_id}/workspaces`) shows six fields on each `data` entry: `created_by_actor_id`, `implicit`, `service_account_id`, `type`, `workspace_id` and `workspace_role`. The `type` value is `"service_account_workspace_member"`. The full example looks like this:

```json
{
  "data": [
    {
      "created_by_actor_id": "created_by_actor_id",
      "implicit": true,
      "service_account_id": "service_account_id",
      "type": "service_account_workspace_member",
      "workspace_id": "workspace_id",
      "workspace_role": "workspace_admin"
    }
  ],
  "next_page": "next_page"
}
```

Here `workspace_role` is the service account's role in that workspace, and `implicit: true` marks an implicit default-workspace membership.